**Help me price this: about 2,000 hours a month of Claude code execution, with no search or fetch tools in the requests.**

When a request includes neither `web_search_20260209` nor `web_fetch_20260209` (or later versions), the code execution tool is billed by execution time, tracked separately from tokens. Each organization gets 1,550 free hours per month, and usage beyond that costs $0.05 USD per hour, per container. At 2,000 billed hours, 450 are chargeable, which is $22.50 plus your token costs.

Two rules can push the hours above your estimate. Execution time has a 5-minute minimum. Also, files included in a request are preloaded onto the container, so execution time is billed for that request even if the tool is never called.